A marketing consultant, Amara, has wrapped up work with a client. During the project she sent links to five different Claude conversations, and she now wants all five closed off. Hunting down each conversation and changing its visibility separately sounds tedious.

Claude offers a single place to do this. Amara goes to Settings > Privacy, finds the Your data section, and clicks "Manage" next to Shared chats. The Shared chats modal opens with each chat's title, date shared and link, which helps her pick out the five from this project.

Next to each listed chat is an "Unshare" option. Clicking it revokes access to the last snapshot she shared for that chat, meaning the copy of the conversation that the link displayed. She clicks "Unshare" beside each of the five entries in turn.